Custom instructions in Claude Tag (Claude in Slack) can be set at three levels, called scopes: **Slack**, which covers every connected workspace and channel, a single workspace, and a single channel. When several scopes above a channel carry instructions, Claude Tag concatenates them in a fixed order: the **Slack** text first, the workspace text second and the channel text last. The channel's text is an addition, and it doesn't replace anything set at the workspace or **Slack** level.